**Reference: the ten tools of the Strand AI connector for Claude**

The Strand AI connector gives Claude ten tools for working with Lattice, Strand AI's capability for predicting spatially resolved protein-marker channels from routine H&E histology slides. Grouped by the object that each name refers to, they are:

| Object | Tools |
|---|---|
| Samples | `upload_sample`, `list_samples`, `get_sample`, `update_sample`, `segment_sample` |
| Markers | `list_markers` |
| Jobs | `submit_job`, `get_job`, `cancel_job` |
| Results | `download_results` |

Half of the tools act on samples, three act on inference jobs, and markers and results have one tool each.

All of the tools operate within a connection that OAuth has bound to a single Strand AI user and organization.

File contents are handled by direct transfer. When a slide is uploaded or a result is downloaded, the bytes pass directly between the client and Strand AI-managed storage. Uploaded slides must be de-identified whole-slide images, and downloaded results are in OME-Zarr or OME-TIFF format.

The tools also differ in their effect on credits. No credits are used for reads, for discovering markers, for segmentation or for a dry-run estimate of a job. A real submission is different, because it reserves the estimate that was displayed.

The connector is for research use only and is not for clinical or diagnostic procedures.